Dmitri built a warehouse Model Context Protocol (MCP) server with the C# SDK and ASP.NET Core, using `AddJwtBearer` to validate tokens. His employer then switched to a login provider whose tokens are unreadable strings, and he is about to write his own HTTP calls to check them.

These are opaque tokens, and there are ready-made options. If the authorization server has its own ASP.NET Core library, he should use it in place of `AddJwtBearer`. If none exists and the authorization server supports token introspection (RFC 7662), he should use `AddOAuth2Introspection` from the `Duende.AspNetCore.Authentication.OAuth2Introspection` package.

The Duende handler leaves one check to him: it doesn't validate `aud`, the token's audience. Dmitri must check `aud` in the `OnTokenValidated` event, confirming that it is present and contains the expected audience, usually his MCP server's URL.